**Status and text are read as a pair**

Neither the HTTP status nor the message alone identifies a failed Claude API call from a `limited` cloud sandbox, the restricted-network sandbox of Claude Managed Agents (beta; header `managed-agents-2026-04-01`). Four cases show why both are needed.

*One message, two statuses.* The opening `Requests sent from a sandbox with restricted network access are not allowed to use this endpoint.` is used twice. With 403, it points to a create or update request for a vault or vault credential. With 400, it points to one of the other calls that are restricted with 400.

*One resource, two statuses.* A reader who has seen several vault errors might expect all of them to be 403. Validation of an `mcp_oauth` vault credential breaks that pattern: it returns 400, and the text opens with `Requests sent from a sandbox with restricted network access are not allowed to validate a credential.`

*Catch-all messages.* Restricted calls without wording of their own fall back to a generic message chosen by status. For the 400 group, it is the "use this endpoint" text quoted above. For the 403 group, it is `Access restricted by network policy. Contact IT Administrator.`

*One status, two origins.* A 403 is not always a Claude API restriction. When the error names a blocked host, it is a different error, and the place to look is the set of hosts that the environment allows. When the 403 instead carries one of the restriction messages, the Claude API rejected the call, and the remedy is to make that call from outside the sandbox.